Pattern 60, the "Easiest-interpretation trap" in the math-olympiad plugin's verifier_patterns.md, is run by asking "under which reading is this a real problem?" If an interpretation turns the problem into a one-liner and the problem is worth 7 points, that interpretation is probably the wrong choice. The pattern directs the solver to solve the hard reading and to note the easy reading only as a remark.